**Asana's `/projects` endpoints**

`GET /projects` lists Asana projects by `workspace` or `team` and accepts a boolean `archived` parameter. `POST /projects` creates a project from body `data` fields `name`, `workspace` (or `team`), `notes`, `public`, `color` and `default_view`. `PUT /projects/{project_gid}` updates one, and only the changed fields should be sent under `data`. `DELETE /projects/{project_gid}` deletes the project. This summary follows the asana-api skill's reference in anthropics/claude-tag-plugins.

```
GET    /projects
POST   /projects
PUT    /projects/{project_gid}
DELETE /projects/{project_gid}
```